"How Anthropic's legal team cut review times from days to hours with Claude" is an article that Anthropic published on December 8, 2025. It features Mark Pike, Associate General Counsel and a product lawyer at Anthropic, who describes how the company's legal team uses Claude to build workflows. According to the article, these workflows require no coding and automate repetitive tasks such as reviewing marketing content and redlining contracts.